**Is my model covered for agent memory on self-hosted infrastructure?**

Check the model ID by its version. IDs with a version starting at 4 that qualify are `claude-opus-4-8`, `claude-opus-4-7`, `claude-opus-4-6`, `claude-sonnet-4-6`, `claude-opus-4-5-20251101`, and `claude-haiku-4-5-20251001`. With a version starting at 5, they are `claude-fable-5`, `claude-fable-5-1`, `claude-fable-5-2`, `claude-mythos-5`, `claude-mythos-5-1`, `claude-mythos-5-2`, `claude-opus-5`, `claude-opus-5-5`, `claude-opus-5-6`, `claude-sonnet-5`, `claude-sonnet-5-5`, `claude-sonnet-5-6`, and `claude-haiku-5-5`. One more, `claude-mythos-preview`, carries no version number. A match means the model is supported for memory stores in Claude Managed Agents self-hosted sandboxes, a beta feature on the Claude API.